An operations lead at a logistics firm has heard colleagues grumble about the wait while Claude.ai connects to the company's shipment-tracking tool. He asks whether anything has been done on Anthropic's side to shorten that wait.

The tool is connected as an MCP (Model Context Protocol) server, and a draft announcement in the anthropics/claude-ai-mcp GitHub repository speaks to his question. According to that draft, "Reduced MCP session initialization overhead," Claude.ai now performs fewer round-trips during MCP session setup, "resulting in faster connection times for MCP servers." A round-trip is one message sent out and answered, so fewer of them means less back-and-forth before the session is ready.

The claim concerns connection time, and the document carries the status "Draft - needs comms review." If he meets a bug with the integration, the repository takes reports through its Issues.